**What `command` may contain in an exec-form Claude Code hook**

In exec form, the mode a Claude Code command hook uses when `args` is set, `command` holds the executable name or path only. If it is a bare name with no path separator and it contains whitespace, Claude Code logs a warning because the spawn will fail: no executable is named `node script.js`. The extra tokens belong in `args`. An absolute path with spaces, such as `C:\Program Files\nodejs\node.exe`, is one valid executable and doesn't trigger the warning.